Matching the executor's capability is not enough for a model to serve as its advisor. A second floor, Claude Sonnet 4.6, also applies: in general the advising model must be at least as capable as both. Claude Haiku 4.5, for example, is not an accepted advisor for any listed executor, not even for a Haiku 4.5 executor. This two-part rule belongs to the Claude API's beta advisor tool (`advisor_20260301`), where the executor performs the task and the advisor supplies guidance mid-generation. The precise set of valid advisors is fixed separately for every executor model.